**Is there a whitelist of file extensions for Managed Agents? I see .csv and .py mentioned, but mine is something else.**

There is no extension allowlist. In Claude Managed Agents (beta, header `managed-agents-2026-04-01`), an agent can work with any file type that you mount in its session sandbox. Source code, data files, documents, archives and binaries are commonly named categories, but they are examples and do not limit what you can provide.

The steps are the same whatever the format: upload the file through the Files API, then list it in the session's `resources` array. On Amazon Bedrock, sessions get files without the Files API. Keep the count in mind instead, since each session supports a maximum of 500 files.